**When testing an AI code reviewer, isn't the share of bugs it catches the only number that matters?**

Deloitte's approach says otherwise. It builds code review cases with known defects so it can count three things together: the bugs a model catches, the bugs it misses, and false alarms, meaning issues flagged that don't really exist. Carl Bennett, CIO of Deloitte Consulting LLP, explained why: "If you measure only bugs caught, you can reward a model for raising every possible concern. If you measure only false alarms, a model that says very little can look good while missing important defects." Measured this way, Deloitte found that Claude Opus 5.5 caught more of the known bugs while giving reviewers less noise to work through.